**How is access controlled on Claude Platform on AWS? Is there a separate permissions system I have to learn?**

Claude Platform on AWS uses AWS IAM, so you control access through AWS policies. Each Claude API route corresponds to an IAM action, and those actions sit under the service prefix `aws-external-anthropic`. In a policy you join the prefix and the action name with a colon. The action that authorizes `POST /v1/messages`, for example, is written like this:

```text
aws-external-anthropic:CreateInference
```

The resource type that the service defines is `workspace`. When you plan a policy, start from the routes a principal needs to call and find the `aws-external-anthropic` action that each one maps to.